A hardware engineer often gives Claude Code screenshots of error dialogs and PDF datasheets. Her company is moving from a Claude subscription to Microsoft Foundry (`CLAUDE_CODE_USE_FOUNDRY`), and she has started retyping datasheets as plain text because she can't find images or PDFs among Foundry's Claude Code features.

She can stop retyping. Vision, which covers image input, and PDF input are capabilities of the Claude model rather than Claude Code features, and the same goes for extended thinking. They work on every provider that offers the model.

What she needs to check is whether the model that she uses is offered on Microsoft Foundry, since available models and context-window sizes are listed per provider and region. Actual Claude Code features follow different rules: fast mode, Advisor, and Channels, for instance, are not available on Foundry.